**Writing a message as a struct literal in Go (Claude API, SDK v2)**

To build an assistant message by hand with v2 of Anthropic's Go SDK, which sends API version `2026-10-21`, put a pointer to the role's type in the matching field. Don't set `Role`; the role type writes it when marshaled.

```go
anthropic.MessageParam{OfAssistant: &anthropic.AssistantMessageParam{
	Content: blocks,
}}
```

Here `blocks` is the message's content. A user message goes in `OfUser` as a `*UserMessageParam`, and a system message goes in `OfSystem` as a `*SystemMessageParam`. Those fields, with `OfAssistant`, make up the `MessageParam` union, and the beta `BetaMessageParam` is organized likewise.